Two sponsors from the same organization are not enough for a candidate in the Model Context Protocol (MCP) project who relies on Members or Maintainers for backing, because that pair must represent different organizations. One sponsor suffices only when that person is a Core Maintainer or a Lead Maintainer. After sponsorship, the nomination is approved by no-objection. This is how a contributor is sponsored and approved as an MCP Member.